Getting from an open-ended app idea to a written product spec takes one sentence of prompting in the first phase of Anthropic's "How We Claude Code" workshop. In that sentence, the user states a wish to build a bill-splitting app and requests Claude's help in working the idea up into a spec. That request is the phase 1 exploration prompt, stored at `how-we-claude-code/phase-1-exploration/PROMPT.MD` in the anthropics/cwc-workshops repository on GitHub, where it forms part of an unmaintained workshop sample.